`middleware=[logging_middleware, timing_middleware]` on an Anthropic Python SDK client makes logging the outer layer and timing the inner one. Middleware is code that runs before a request is sent and after its response arrives. With this registration, four steps happen in sequence: logging "before", timing "before", timing "after", logging "after".

```python
import time
from anthropic import Anthropic

def logging_middleware(request, call_next):
    print(f"-> {request.method} {request.url}")  # step 1
    response = call_next(request)
    print(f"<- {response.status_code}")          # step 4
    return response

def timing_middleware(request, call_next):
    start = time.monotonic()                     # step 2
    response = call_next(request)
    print(time.monotonic() - start)              # step 3
    return response

client = Anthropic(middleware=[logging_middleware, timing_middleware])
```